A dedicated issuer for the bootstrap rule, meaning the federation rule that lets a workload manage Workload Identity Federation (WIF) itself, keeps other issuers editable through the Claude Admin API. The reason is a restriction on OAuth callers: they cannot update a federation issuer (`fdis_...`) that backs a rule whose `oauth_scope` is anything besides `workspace:developer` or `workspace:inference`, such as `org:admin` or `workspace:manage_tunnels`. With the bootstrap rule on its own issuer, the issuers behind workspace-scoped rules stay updatable.